Priya built a shopping list that opens inside a Claude conversation. Her users like seeing it on screen, but they keep typing "add milk" to Claude and expecting the list in front of them to change.

Her list is an MCP App, an interactive UI added to an MCP server, and the feature she needs is an app tool. An app tool is a tool registered in the MCP App that lets Claude change what the app shows while a user has it open. With an `add_item` app tool in place, a user asks Claude to add milk, and milk appears in the list on screen.

App tools aren't available in every organization or conversation. Priya should test whether her organization has access and keep the list working without them. In an organization without app tools, the rest of the app's view continues to work.